# Comparison: What Four Nonprofits Built with Claude

Building new tools is one use described in the testimonials on Anthropic's Claude for Nonprofits page. Four organizations reported building quite different things, and each row below reflects the organization's own account.

| Builder | What was or is being built | Purpose |
|---|---|---|
| The makers of Rumi | Rumi, an open source pocket coach | Lesson planning and daily coaching for teachers |
| A small team using Claude Code, Anthropic's coding tool | A citizen feedback tool | Traceable, clustered reports for governments |
| Braven's IT team | Claude skills | Shared use by the whole organization |
| Colnodo | An information platform | Global information on Community-Centered Connectivity Initiatives |

**Rumi** comes with the most figures. Its makers say that their agents turn a national curriculum into a year of daily lessons in a week, a job that used to take expert teams years, and then coach teachers daily in their own language. They report supporting 16,000 teachers and 418,000 learners across 6 countries, with 95% of teachers rating the lesson plans as useful.

**The feedback tool** takes input from WhatsApp, voice notes and forms. The team said that Claude Code helped it prototype and iterate rapidly, and that governments can see both the aggregated suggestions and the voices behind them.

**Braven** built for its own staff. It said that everyone has access to Claude and that it ran its own training.

**Colnodo** pairs its platform with an internal use, improving the monitoring of its projects, while helping to bring internet access to rural communities in Colombia.